`client.files` is the entry point to the Claude Files API in the Anthropic Ruby SDK. The Files API lets a developer upload a file once and then point to it by ID inside a message. It is out of beta, so calls made through `client.files` carry no beta header. This form of access needs SDK version 1.64.0 or later.

```ruby
require "pathname"

file = client.files.upload(
  file: Anthropic::FilePart.new(Pathname("report.pdf"), content_type: "application/pdf")
)
```

The upload above sends nothing beta-related along with the request.